Where a policy permits hooks from plugins only, some Claude Code skills have their hooks kept out. Version 2.1.304, dated October 19, 2026, added a second consequence for such a skill when it is used in the main conversation. Besides having its hooks excluded, the skill stopped receiving what it declares in `allowed-tools`.